**Trying Claude Gateway before the private-access networking exists**

Someone testing the gateway in a greenfield setup, with no private path from the corporate network to `run.app`, needs a browser whose traffic originates inside the VPC. One way is to open an SSH SOCKS tunnel over IAP to an in-VPC VM and proxy the browser through that VM. Working from inside the VPC in this manner is how the OAuth bootstrap gets finished in a trial of the Claude Gateway Terraform module for Cloud Run, from the anthropics/claude-code repository.